The reference design task that Anthropic scoped with Diode Computers was agentic: Claude took the documentation for a chip as input and was asked to produce a full reference design for it in Zener, Diode's language for describing circuit board schematics. Doing this correctly required Claude to read many pages of documentation and understand dense technical writing and figures. It then had to write a full configurable schematic expressing all of the chip's configurations and operating modes.